**Stopping a design tool from fetching weights it already has**

Setting a tool's weights or cache variable to the location where the weights were built into the image stops it from trying to download them, and updating `TOOLS.md` removes any mismatch between the recorded path and the real one. These two steps answer the two likely causes: a tool whose default is to fetch, and a path in the image that does not match the file. The pairing comes from the cluster troubleshooting table of Binder Gauntlet, the binder design guide in the anthropics/life-sciences repository.